# Choosing a Mantle configuration for Claude Code

Mantle is the Amazon Bedrock endpoint that exposes Claude through the native Anthropic API shape, as an alternative to the Amazon Bedrock Invoke API. In Claude Code it draws on the AWS credentials and `awsAuthRefresh` configuration that you use for Amazon Bedrock. Two questions decide the setup: whether Mantle offers all of your models, and who attaches the AWS credentials.

**You connect directly and Mantle has every model you need.** Set `CLAUDE_CODE_USE_MANTLE=1` and your AWS region. The provider line in `/status` should read `Amazon Bedrock (Mantle)`.

**You connect directly and some of your models are missing from Mantle.** The models available to you on Mantle may not include everything that you use today. Without a gateway, you can enable both providers in one session:

```bash
export CLAUDE_CODE_USE_BEDROCK=1
export CLAUDE_CODE_USE_MANTLE=1
```

The model ID then decides the route. An ID in the Mantle format, such as `anthropic.claude-sonnet-5`, goes to Mantle, and every other ID goes to the Invoke API. In this arrangement `/status` displays `Amazon Bedrock + Amazon Bedrock (Mantle)`.

**Your organization's LLM gateway adds the AWS credentials on the server.** Here Claude Code should not authenticate the requests itself. Turn client-side authentication off and give it the gateway's address:

```bash
export CLAUDE_CODE_USE_MANTLE=1
export CLAUDE_CODE_SKIP_MANTLE_AUTH=1
export ANTHROPIC_BEDROCK_MANTLE_BASE_URL=https://your-gateway.example.com
```

With `CLAUDE_CODE_SKIP_MANTLE_AUTH=1`, requests leave Claude Code carrying neither a SigV4 signature nor an `x-api-key` header.